A veteran insurance broker has watched new technology firms promise to cut people like him out of the process, and he wonders whether any company using AI still sees a place for his work. Anthropic's Newfront case study acknowledges the trend: many insurance-tech companies try to fix the industry's inefficiencies by fully automating insurance, believing that removing human brokers will reduce costs and speed up processes. Newfront, an insurance platform that uses Claude, takes a different position. Its co-founder and CTO, Gordon Wintrob, said "the insurance industry needs both human expertise and advanced technology." He described the division of labor this way: "Our platform uses AI to handle routine tasks so our brokers can focus on what matters: providing strategic guidance and solving complex problems for clients."